Assigning and listing supervisors on a Zoom Contact Center queue are not given write or read OAuth scopes in the granular scopes reference of the Zoom plugin for Claude, unlike queue agents, which are assigned with `contact_center:write:queue_agent:admin`. Instead, assigning, listing and unassigning supervisors all point to one entry with a delete action, `contact_center:delete:queue_supervisor:admin`.